A build engineer launches Claude Code from a script. Her team's standing instructions live in a text file, and each job needs one extra sentence of its own. Her script has been joining the file and the sentence into a temporary file before every run.

Claude Code 2.1.283 (September 25, 2026) removed the need for that step. It changed `--system-prompt` and `--append-system-prompt` to accept their text form and their `-file` form together. When both are given, the file's text comes first and the inline text follows it.

```bash
claude --append-system-prompt-file team-rules.txt \
  --append-system-prompt "This job covers the billing module only."
```

Here the contents of `team-rules.txt` come before the billing sentence. The same pairing and the same order apply to `--system-prompt` and its `-file` form.